Without changing anything in her project, a web developer on Claude Code v2.1.266 finds every request rejected with a `400`, worded by her company's LLM gateway (its proxy to the model provider), complaining about a tool's input schema or its `pattern`.

In a gradual rollout on v2.1.265 through v2.1.267, the Artifact tool's schema carries a regular expression with `\p{...}` Unicode character classes. The Anthropic API accepts it, but a gateway or upstream that checks each tool schema's `pattern` with its own regex engine rejects the whole request. Updating to v2.1.268 or later solves it, because those versions don't send the regular expression. If she must stay on an affected version, turning artifacts off removes the tool and its schema from requests.